**Do I need a beta header to list a Managed Agents session's files?**

I upload with plain `client.files.upload` in Python, so I assumed that listing one session's files needs nothing special either. True?

**Answer:** Not for this filter. To list the files of a Claude Managed Agents (beta) session, you pass the session ID as `scope_id`, and the Files API list request must then carry the `managed-agents-2026-04-01` beta header. SDK and CLI calls therefore use the `beta` namespace and supply the header explicitly. In Python:

```python
files = client.beta.files.list(scope_id=session.id, betas=["managed-agents-2026-04-01"])
```

The parameter is spelled `scopeId` in Java, `scopeID` in PHP and `ScopeID` in C# and Go, and the same header requirement applies.